"Multi-Step Workflow" is one of the common patterns in tool-usage.md, the guide to using Model Context Protocol (MCP) tools that ships with the mcp-integration skill of the plugin-dev toolkit for Claude Code (anthropics/claude-plugins-official). The pattern has five steps. Setup gathers all the required information. Validate checks that the data is complete. Execute runs a chain of MCP tool calls. Verify confirms that all steps succeeded. Report provides a summary to the user. Two of the steps, Setup and Validate, come before the chain of calls, and two, Verify and Report, come after it.